Four CIDR lines are enough to let an MCP tunnel proxy reach both private networks and loopback during a local test:

```yaml
upstream:
  allowed_ips:
    - 10.0.0.0/8
    - 172.16.0.0/12
    - 192.168.0.0/16
    - 127.0.0.0/8       # loopback, for local testing only
```

The RFC1918 ranges appear explicitly because a configured list supersedes the proxy's default. The loopback range `127.0.0.0/8` belongs in local testing and nowhere else. For MCP tunnels on Claude Platform (research preview), this YAML is the `upstream.allowed_ips` setting, and its file is `config/mcp-proxy.yaml`.